An audiobook-script tool asks Claude for one chapter adaptation at a time, always from the same source novel. A chapter takes about four minutes to generate, an editor skims it for two, and the next request finds nothing to reuse. The developer had expected five minutes after each answer finished.

In Claude API prompt caching, the lifetime is measured from the start of the request that writes or reads the entry, not from the end of its response. Generation time counts against it, so a follow-up's window is the lifetime minus the generation time. With the default 5-minute minimum lifetime and four minutes of output, about one minute remains, and the editor's skim uses it up.

When long responses mean that the next request might start after the lifetime elapses, use the 1-hour cache TTL (time to live) for the novel.